A UX researcher is reviewing studies on voice interfaces, and new ones keep arriving. Claude has drawn her an inline literature map, which clusters her papers by claim and shows tension lines where camps disagree. She dreads gathering and uploading the full stack again each time another paper turns up.

The fix is to ask Claude to turn the map into an artifact, which keeps the map live so she can go on iterating on it across the review. She can write, "Turn this map into an artifact." When a new study appears next week, she adds that paper and has Claude redraw the map, without re-uploading the rest.

If she only needed a picture of the map as it stands, hovering over it would show options to copy an image.